**Q: I'm sketching the architecture for a retail assistant on Claude Managed Agents. My plan creates a fresh agent and container definition for every customer who shows up. Is that how it has to work, and what does a session minimally depend on?**

It doesn't have to work that way. Every session in Claude Managed Agents needs two things. The first is an agent, which consists of the model, the system prompt and the tools. The second is an environment, which is the container the agent runs in. You can create both once and reuse them across many customers and sessions. In the shopping assistant pattern, what typically differs per customer is the memory store (in public beta as of April 2026), a container of text files holding that person's preferences, which you attach to each session.